One feature of the Zoom Video SDK for Web is marked as unavailable on Safari in the compatibility table of the partner-built Zoom plugin's web reference, and that feature is virtual background. On the other three browsers it works from a stated version onward: Firefox needs version 90 or later, while Chrome and Edge each need version 80 or later.